**Does `CLAUDE_CODE_AUTO_MODE_SERVER=0` keep working after February 2027?**

*We set `CLAUDE_CODE_AUTO_MODE_SERVER` to `0` so that Code sessions in Claude Desktop on 3P don't send session details to the model provider. I figure that setting carries us through the upcoming Auto mode change.*

It doesn't. After Claude Code's built-in safety check ends on February 16, 2027, at 10 AM Pacific Time (18:00 UTC), sessions request the provider's Auto mode review even when that variable is `0`. Each such request describes the session, including details such as folder paths and a user name.

If the variable is what you depend on, turn off **Allow Auto mode** (`autoModeEnabled`) before the check ends. Auto mode then disappears from the Claude and Code tabs once each user quits and reopens Claude Desktop.